**Where identity provider details go in Claude Desktop's configuration**

An identity engineer has registered an app with the university's login service and holds a client ID and issuer address. He needs to know where Claude Desktop expects them.

Two MDM keys (names for plist or registry deployment) arrived in Claude Desktop v2.7032.0 (2026-09-22). `inferenceIdpOidc` is an object describing the OpenID Connect provider, and `inferenceIdpAuthFlow` selects the sign-in flow, `browser` or `broker`. They are used with `inferenceCredentialKind: "external-idp"` on the gateway and Bedrock providers. For local-file or bootstrap remote configuration, that release used this JSON shape, with placeholders showing types:

```json
{
  "inference": {
    "credential": {
      "authFlow": "<browser|broker>",
      "oidc": {
        "clientId": "<string>",
        "issuer": "<string>",
        "authorizationUrl": "<string>",
        "tokenUrl": "<string>",
        "bearerTokenType": "<id_token|access_token>",
        "scopes": "<string>",
        "appendOfflineAccess": "<boolean>",
        "resource": "<string>",
        "redirectPort": "<integer>",
        "redirectHost": "<127.0.0.1|localhost>",
        "additionalRedirectReferrerHosts": "<string>"
      }
    }
  }
}
```

His client ID goes in `clientId` and the issuer address in `issuer`. `scopes` is a string, not an array.